**Filter lists in the Usage and Cost Analytics API**

Filter lists in the Usage and Cost Analytics API (beta), such as those for API keys, workspaces, and `models[]`, each take up to 100 values. An unknown API key ID or workspace ID matches nothing and returns no error, and a misspelled `models[]` name behaves the same way. The legacy Usage and Cost API handled this differently: it returned an error for an unknown API key or workspace ID.